Fifteen days is how far the daily re-read of the Compliance API's Activity Feed reaches, so it is also how long the daily Security posture check waits for a missing activity. Only after re-reading the feed and getting nothing in that window do you store a placeholder (a stand-in for the activity) and flag it. On your first run for an organization there is no wait and no review. This handling covers decision-table row 10, an attestation in the endpoint response with no stored activity or only ones predating `attested_at`, and row 11, `failed` with `null` `current_value` where the store lacks a `control_failed` attestation.